**Q: On Amazon Bedrock, our managed settings list the models that Claude Code may use. Do prompt hooks and agent hooks keep to the regions in that list?**

They do when the list is matched exactly. Claude Code 2.1.359 (January 5, 2027) changed prompt and agent hooks on Amazon Bedrock to stay in the regions of a managed `availableModels` list when `availableModelsMatch` is `"exact"`.

Three conditions define the change: the provider is Amazon Bedrock, the `availableModels` list is a managed one, and `availableModelsMatch` has the value `"exact"`. If you want these two kinds of hook to remain in your list's regions, confirm that value and that your users run 2.1.359 or later.